The Admin API is the part of Claude Platform that allows users to programmatically manage their organization's resources. Anthropic released the Admin API on November 21, 2024. Its subject is the organization's resources, so it is the API to use when code needs to carry out that kind of administration.